Every test question for a museum's Claude audio-guide writer has background details: the gallery number, the curator who wrote it, and whether the exhibit is temporary. The developer keeps these in a separate notebook because they are neither part of the prompt nor a score.

A hillclimb eval has a place for them. In the hillclimb state schema (v2), an `Example` is one test case in `state.json`, and its optional `meta` object holds arbitrary sidecar data. The type is `{ [k]: any }`, so the developer chooses the keys, and the values can be numbers, strings, booleans or nested structures.

```json
{
  "id": "gallery-q12",
  "prompt": "Describe the bronze bell for a ten-year-old.",
  "meta": { "gallery": 4, "curator": "Ines", "temporary": true },
  "results": { "baseline": [] }
}
```

Cases with nothing extra to record can omit `meta`.